Scope, examples and composition are the areas where Anthropic's webinar "Agent Skills: Transform Claude from Assistant to Specialized Agent" gives best practices to people building their own workflows for Claude. Those builders have three routes available, the Skill Creator, the API and Claude Code, and each route produces a custom Agent Skill.